Of Claude Opus 5.6, Claude Opus 5.5 and Claude Opus 5, only one lets a Messages API request shut thinking off, and that is Claude Opus 5 (`claude-opus-5`). It uses adaptive thinking (the model picks when and how much to think) if `thinking` is left out, and it stops when given the `disabled` type, provided the effort level is `high` or lower. With `claude-opus-5-6` and `claude-opus-5-5`, adaptive thinking stays on regardless.

```json
{
  "model": "claude-opus-5",
  "max_tokens": 1024,
  "thinking": {"type": "disabled"},
  "output_config": {"effort": "high"},
  "messages": [{"role": "user", "content": "Summarize this changelog."}]
}
```